**Telling an account problem from an edit problem on Claude Sonnet 5.5**

When Claude Sonnet 5.5 loses replayed reasoning and changing `prefix_mismatch_behavior` makes no difference, check whether the `thinking` blocks came from another account that is not linked to the sender. Such a drop is not a history edit, which is why the setting cannot influence it, and nothing signals it unless the preserved-thinking beta header is sent. With that header, the Claude API and Google Cloud Vertex AI name the cause as `organization_binding_mismatch`:

```
{"type": "thinking_dropped", "reason": "organization_binding_mismatch", "path": ...}
```